**Q: I saw `kling-3-pro` in the QuickDesign skill. What is it, and how is it classed there?**

`kling-3-pro` is the slug for Kling 3 Pro, a video generation model that has its own model page in the QuickDesign skill. That skill, in the anthropics/claude-plugins-community repository, covers the `@quickdesign/cli` command-line tool for generating images and videos from a terminal. The page's front matter includes these fields:

```
slug: kling-3-pro
category: video_generate
provider: fal
status: budget
```

The page calls Kling 3 Pro a "cinematic motion model". Its `budget` status matches how the skill positions it: a lower-cost alternative to Seedance 2.0 R2V (reference-to-video) for simple loops, b-roll and clips without a spoken script, or the model to use when a user explicitly asks for Kling.